Whether a round's chat update needs the whole markdown status table depends on which report viewer an eval hill-climb of a Claude app uses. With the full viewer, linking to `report.html#tab=summary` is enough, since the Summary tab reproduces the table with sorting and puts the diff drawer a click away. Without it, cost per run, spend, performance and guardrail numbers would go unseen, because the lite report of `/claude-api hillclimb` shows just the primary metric. In that case the table is pasted below the headline.